**Providing MCP servers to developers as part of Claude Code policy**

An organization that wants to manage the MCP servers it gives Claude Code users has a choice between a key and a file. The key is `managedMcpServers`. The file can accompany whichever route already carries the organization's managed settings (server-managed, MDM or OS-level, file-based, or `HKCU` registry), and its name is `managed-mcp.json`.